**Q: What do I need in place so the directory portal can read my private plugin repo?**

The developer portal for Anthropic's directory, at claude.ai/directory/manage, reads a private GitHub repository only when all three of these conditions hold:

1. The GitHub account you connected to claude.ai, in the organization you're submitting from, can push to the repository.
2. You agree to the source upload, confirming that the repository's source goes to Anthropic for automated scanning and is visible to Anthropic reviewers.
3. The Claude GitHub App is installed on the repository and connected to your Claude organization.

Meeting these lets you validate and submit the plugin while it's private. Publishing and relisting still require making the repository public.